# State trace: what changes after each action on a scheduled agent

The table follows one scheduled report-building agent on Claude Managed Agents (beta), hosted on Claude Models on Google Cloud (Anthropic managed). A deployment starts sessions on a schedule. The current session has a workflow run open when the operator begins.

| Operator action | Session | Deployment |
| --- | --- | --- |
| Revokes Google Cloud access | Still `running` | Schedule still active |
| Sends `user.interrupt` by itself | Model response stops, but the workflow run keeps it `running` | Schedule still active |
| Pauses the deployment | Unchanged | No new scheduled runs; manual runs allowed |
| Sends `user.message` asking the agent to stop its runs, then waits | Goes `idle` | Paused |
| Archives the session | History kept, new events blocked | Paused |
| Archives the deployment | Unchanged | Schedule ended permanently |

**Row 1.** Google Cloud IAM controls access on this platform, yet removing access changes neither column. Only the Managed Agents controls in the later rows stop the work.

**Rows 2 and 3.** Each action changes one column only, so a scheduled agent needs both. The interrupt does nothing to the schedule, and pausing or archiving a deployment lets sessions that are already running continue.

**Row 4.** With no workflow run open, the session would have gone `idle` at row 2. An interrupt ends no workflow run, which makes the extra message necessary, and there can be tool calls to cancel before it.

**Row 5.** This action could not come earlier, since a running session cannot be archived or deleted. Deleting instead would permanently remove the record, events and sandbox.

**Row 6.** This step is optional and suits an agent that should never run on its schedule again.